`computer_20251124` is an earlier version of Claude's computer use tool, and it needs a beta header. Four models support computer use through this version alone: Claude Opus 4.7, Claude Opus 4.6, Claude Sonnet 4.6, and Claude Opus 4.5. The beta headers that exist for earlier computer use versions are `computer-use-2025-11-24` and `computer-use-2025-01-24`.